The `allowed_hosts` array tells a Claude Managed Agents (beta) cloud environment which hosts its sandbox may contact when `networking` has type `limited`. Java and PHP spell the field `allowedHosts`, while C# and Go spell it `AllowedHosts`. Each entry takes one of two forms: a bare hostname or a wildcard pattern like `*.example.com`. A URL scheme, a port and a path are all excluded, so `https://api.example.com/v1` must be written as `api.example.com`. In the Python SDK:

```python
environment = client.beta.environments.create(
    name="api-access",
    config={
        "type": "cloud",
        "networking": {
            "type": "limited",
            "allowed_hosts": ["api.example.com", "*.example.org"],
        },
    },
)
```